**Running one session from Python inside the container**

A Python program that serves as the entrypoint of a self-hosted Claude Managed Agents (beta) sandbox gets its session details from the environment. The spawn script has already forwarded the `ANTHROPIC_*` variables, including the session's credential in `ANTHROPIC_WORK_SECRET`. No API key or environment key is given to the client:

```python
async with AsyncAnthropic() as client:
    worker = EnvironmentWorker(client, workdir="/workspace")
    task = asyncio.create_task(worker.handle_item())
    await task
```

The class comes from `anthropic.lib.environments`, and the method that reads those variables and authenticates with the secret (Python SDK 1.5.0 or later) is `handle_item()`.